A freelance developer, Marit, has a habit of skipping a login prompt on her client's test site by bookmarking it as `https://marit:secret@test.example.com`. She plans to reuse that address for the app preview in Claude.

That address isn't valid there. In the Claude Desktop Code tab, the `url` field in `.claude/launch.json` sets the address that the preview opens, and it has two rules that hold for every value. The scheme must be `http` or `https`, and the address must not contain a username or password.

Marit removes the credentials and writes `"url": "https://test.example.com"`. Since that address isn't localhost, it goes through the same site approval as a new site that Claude opens in the preview.